A technical writer named Hana wants to package a prompt for her documentation team and asks what the file itself should look like.

The plugin-dev command-development skill describes a Claude Code slash command as a Markdown file. It may begin with YAML frontmatter, a block of settings between `---` lines, and that block is optional. After it comes the prompt content, which can hold arguments, file references and bash execution:

```markdown
---
description: Brief description
argument-hint: [arg1] [arg2]
allowed-tools: Read, Bash(git:*)
---

Command prompt content with:
- Arguments: $1, $2, or $ARGUMENTS
- Files: @path/to/file
- Bash: !`command here`
```

Because the frontmatter is optional, Hana can write only the prompt at first. She can later add fields such as `description`, `argument-hint` and `allowed-tools` at the top.